**Key rotation versus vault removal**

Rotating a key at the service that issued it is the step to take when a key used by a Claude Managed Agents (beta) agent might be exposed. Archiving or deleting the vault (the credential store) or the credential removes the secret from running sessions without a restart, but it has limits. The change can arrive after a delay, the sessions keep running, and a token the agent already fetched with the secret stays in the sandbox.